**So our SOC lead asked me whether TrendAI can watch Claude chats and, if it finds something, whether that lands next to our other alerts. Anyone know?**

Yes on both counts. TrendAI's integration with the Claude Compliance API automatically collects and monitors Claude chat activity across your organization. It scans that activity for three things: prompt injection, harmful content, and sensitive-data leakage.

Findings are then correlated with your broader security signals through SIEM and XDR, which supports investigation and audit-ready compliance and governance. One condition applies to chat content: the Compliance API provides conversations for Claude Enterprise, while Claude Platform customers get activity feed events only, without prompts or model responses.